# Decision Guide: Controlling the End of a Turn in Claude Code

Claude Code offers several ways to act when a turn ends. Pick by what you want to happen.

**You want Claude to pursue a condition and would rather not configure anything.** Run `/goal`. The command is a built-in shortcut for a prompt-based Stop hook that is scoped to the session.

**You want your own check to refuse the stop.** Write a `Stop` hook, which fires once the main agent has finished responding, and return a block with an explanation:

```json
{"decision": "block", "reason": "The tests still fail. Fix them before you stop."}
```

The `reason` tells Claude why it should continue. When the check passes, omit `decision` and Claude is allowed to stop. `SubagentStop` hooks accept the same fields.

**You want to give one more instruction as non-error feedback.** Return it in `additionalContext`:

```json
{
  "hookSpecificOutput": {
    "hookEventName": "Stop",
    "additionalContext": "Please run the test suite before finishing"
  }
}
```

Claude receives the text and keeps working, and you see `Stop hook says: Please run the test suite before finishing` in the terminal transcript.

**You want to react to a turn that didn't finish normally.** `Stop` is the wrong event, since it doesn't run after an interrupt or an API error. Use `Interrupt` (Claude Code v2.1.335 or later) for the first and `StopFailure` for the second.

**You request structured output against a JSON schema.** Your `Stop` hook still runs when Claude returns output that matches the schema. Neither a block nor `additionalContext` is certain to extend the turn in that case, because the turn can end anyway.